**How to give a custom model alias a 1M option in Claude Desktop**

Suppose your Claude apps gateway lists a model as `corp-sonnet` and routes it to an Amazon Bedrock application inference profile, and Claude Desktop's model picker shows no 1M context option for it.

**1. Find the reason.** From Claude Code v2.1.284 on the gateway server, listed models that can run with a 1M context window get the option automatically. An entry is skipped when neither its `id` nor any `upstream_model` value names a Claude model, which is the case here. An entry is also skipped when any upstream that can serve it, even one used only on failover, maps it to a model without 1M support.

**2. Confirm the model's window.** The gateway serves a `[1m]` entry unchecked. Continue only if your upstreams serve this model at 1M.

**3. List the model twice in `gateway.yaml`.** One entry has the plain ID, the other appends `[1m]`, and both use the same `upstream_model` map. This method also works on a gateway server older than v2.1.284.

```yaml
models:
  - id: corp-sonnet
    upstream_model:
      bedrock: arn:aws:bedrock:us-east-2:123456789012:application-inference-profile/sonnet-5-prod
  - id: corp-sonnet[1m]
    upstream_model:
      bedrock: arn:aws:bedrock:us-east-2:123456789012:application-inference-profile/sonnet-5-prod

managed:
  policies:
    - match: {}
      desktop:
        modelPrefer1mContext: true
```

Claude Desktop shows the two entries as a single model with a 1M option.

**4. Decide whether to hide the other choice.** The `modelPrefer1mContext: true` line in the policy's `desktop` block makes the picker show only the 1M option, and it needs Claude Desktop 2.31226.0 or later on members' machines. Leave it out if you don't want that.

**5. Redeploy.** The gateway reads `gateway.yaml` once, at startup.